**I was browsing the Claude marketplace and saw Adobe Workfront in there. What is it actually pitched as? Just curious what it claims to do for someone like me who juggles a lot of projects.**

The listing in the Claude marketplace presents the Adobe Workfront plugin as a way to make Adobe Workfront "a native part of your AI workflow." It calls the plugin "an AI-powered work management agent" and names three benefits: helping you stay on top of deadlines, surfacing risks, and moving work forward faster. Those benefits are the listing's own description of the product. In concrete terms, the same listing says the plugin can search, summarize, create and update projects, tasks, workspaces, planning records and approvals directly from Claude.